Weeks after a publishing house moved Claude Desktop to the Enterprise Admin Console, its administrator notices that a few editors have drifted back to the old setup. He had turned on **Require this organization in Claude Desktop** and assumed that closed the door.

The old managed profile (the macOS configuration profile, Windows registry policy, or Linux managed settings file) still holds its inference provider and bootstrap keys. While those keys stay, users can go back to the profile's configuration from the account menu or the sign-in screen. **Require this organization in Claude Desktop** doesn't remove the profile from the **Which organization do you want to work in?** question.

After a device moves, he should remove the inference provider and bootstrap keys from its profile. The device keeps opening the console's configuration until its user signs out or switches away.